`block.type == "tool_use"` is the filter that selects client tool calls, the ones your code must answer, from a Claude API response in the Anthropic Python SDK. Each match gets a `tool_result` with `tool_use_id` set to `block.id` and `content` set to the tool's output, a fixed string here:

```python
tool_results = [
    {
        "type": "tool_result",
        "tool_use_id": block.id,
        "content": "Linux demo-host 6.8.0-52-generic x86_64 GNU/Linux",
    }
    for block in response.content
    if block.type == "tool_use"
]
```

The filter skips `server_tool_use` blocks, which the API runs and which take no `tool_result` from you.